`claude mcp add --web` in Claude Code accepts exactly two things: a name you choose, then the `https://` address of a remote Model Context Protocol (MCP) server, which becomes a connector on your claude.ai account.

```bash
claude mcp add --web <name> <url>
```

Extra options make it stop with `--web takes only a name and an https address`. Either delete the options that the message names, or drop `--web` and use `--transport http`, which adds the server to your Claude Code configuration and lets you set a scope, headers, or OAuth options.